Priya runs the platform team at a logistics company and has placed an LLM gateway, a proxy that relays model traffic, between Claude Code and her cloud provider. Some requests that leave developers' laptops fail once the gateway passes them on, and she has been asking developers to change their prompts.

The likelier cause is a format mismatch. The API format that a Claude Code client speaks decides what the gateway receives, and the common failure mode is that Claude Code sends one format while the upstream provider behind the gateway accepts another. Claude Code can speak Anthropic Messages, Amazon Bedrock InvokeModel, or Google Cloud's Agent Platform rawPredict.

Priya should first identify which format her developers' clients use and which one the upstream accepts. Bridging any difference between the two is the gateway's job, so the fix belongs in her gateway configuration.